**Q: Two of our subsidiaries show different amounts for what one owes the other. We've been staring at it all afternoon. Where does the finance plugin suggest these gaps tend to come from?**

Five common causes of intercompany differences appear in the reconciliation skill of Anthropic's finance plugin:

- Timing, where one entity has recorded a transaction and the other has not
- Each entity using a different FX (foreign exchange) rate
- Misclassification between intercompany and third-party
- Disputed amounts or unapplied payments
- Period-end cut-off practices that differ across entities

These are the explanations to consider when one entity's receivable does not match the other entity's payable.